An operations analyst at an advisory firm looks at a list of fund transactions and assumes that negative amounts are money paid in and that the top rows are the newest. Her totals for money received don't look right, and the first row turns out to be two years old.

Both assumptions are ones that the `/alts-brief` skill in Anthropic's Claude for Financial Advisors plugin tells Claude to avoid when reading alternative-investment activity. First, Claude classifies each transaction by its type, not by whether the amount is positive or negative, because signs are not a reliable indicator of direction in this data. Second, Claude sorts by trade date itself before calling anything "recent", because activity may arrive ordered by when it was last edited. An old transaction that someone edited last week could otherwise pass as new activity.